A logistics planner clicks a link that a colleague from his company's other subsidiary emailed him, and Claude shows "This invitation isn't available." He is signed in to his personal account.

The link is an artifact invitation between two organizations under the same parent organization, a beta feature on Claude Enterprise plans. To accept it, he must be signed in with an email address at a domain the company has verified, and signed in to an organization under that same parent. Someone who belongs to several organizations, or also has a personal account, switches to the right one first. Otherwise the result is "This invitation isn't available" or "Page not found."

He switches to his work organization and opens the link again. To comment, edit, or open a doc or sheet, he also needs Artifacts turned on in his own organization.